**"Claude can't sign you in to `<server-name>` through this plugin."**

This message in Claude Desktop on 3P (third-party) concerns sign-in to a remote MCP server that a plugin declares in `.mcp.json`. It calls for these checks:

- `disableDeepLinkRegistration` isn't `true`.
- `claude://` links open Claude Desktop.
- The server's entry is valid.
- The entry has no `oauth.clientId`.

The word is "can't". A similar message with "couldn't" points to the authorization server instead.